**Choice of inference provider**

Choice of inference provider is an optional feature found only in self-hosted Claude Managed Agents. It determines where the server sends its model calls. Three kinds of destination are supported: the Claude API, a cloud provider, or a model gateway of your own. The hosted service doesn't offer this option.